Novelist Graham plots chapters by talking to Claude in a café. He tends to stop and think mid-idea, and Claude often jumps in before he has finished.

Graham is in voice mode, Claude's beta spoken-conversation feature on all plans, and its default hands-free setting listens continuously and responds at pauses in speech. If interruptions keep happening, he has three remedies. He can leave shorter gaps between thoughts. He can switch to push-to-talk, holding a button while he speaks and releasing it when finished, which gives him more control over when Claude listens. He can also find a quieter spot if possible, since background noise sometimes triggers false interruptions. Whenever Claude does cut in, he can just start speaking again, and Claude will stop and listen.